Revoking a setup token on a Claude Enterprise MCP tunnel ends its holder's ability to add or revoke a certificate authority (CA), but it leaves earlier additions in place. A CA added with the leaked token stays active after the revoke. The tunnel therefore gets checked by two people: the engineer lists the CAs that should be there, and the Owner compares that list with **Certificates** on the tunnel's page.